**What does "Default folder is ignored" mean?**

*`claude plugin list` started printing a warning that my plugin's `commands/` folder is ignored. How do I make it go away?*

The full text is `Default <folder>/ folder is ignored because the manifest sets "<key>"`, and the `/plugin` interface in Claude Code shows it too. It appears when a plugin has a default folder such as `commands/` while `plugin.json` also sets the key that replaces that folder. Claude Code then loads the paths from the manifest and skips the folder.

Point the key at a path inside the default folder and the warning isn't raised:

```json
{ "commands": ["./commands/deploy.md"] }
```

Here the manifest names a file that lives in `commands/`, which is why Claude Code stays quiet.